Simplicity and maintainability should always take priority when a Claude Code plugin author designs hooks, and advanced patterns such as rate limiting, audit logging or Slack notifications are meant for cases where basic hooks fall short. That guidance is the conclusion of "Advanced Hook Use Cases," the `references/advanced.md` file in the hook-development skill of Anthropic's plugin-dev plugin.